A public library's interlibrary-loan assistant runs on `claude-sonnet-5-6` through the Claude API. Its developer has packaged PDF-handling instructions in a folder and is about to add a system-prompt paragraph announcing that the folder exists.

As an Agent Skill, the folder announces itself. At startup the system prompt includes each Skill's `name` and `description`, taken from the YAML frontmatter of its `SKILL.md`, at roughly 100 tokens per Skill. For a custom Skill named `pdf-processing`, the entry reads:

```
pdf-processing - Extract text and tables from PDF files, fill forms, merge documents. Use when working with PDF files or when the user mentions PDFs, forms, or document extraction.
```

The first sentence says what the Skill does and the second says when to use it; a description must include both. Using the Skill through the API requires the code execution tool and an entry in `container.skills`.